**Final successful request timing**

Final successful request timing is the rule for an eval's model-latency column: only the last request, the one that succeeded, is timed. Client-side retries and the backoff sleeps between them stay out. Were they included, whichever variant ran into more transient errors would look slower, and the eval would report that bad luck as a property of the model, prompt or configuration of the Claude application under test.